**Q: A teammate says reasoning between tool calls only works if we call Anthropic directly, and that Microsoft Foundry doesn't have it yet. True?**

No. Thinking across tool calls, where Claude reasons after each tool result as in Anthropic's inventory agent tutorial, is stable on Microsoft Foundry. It has the same stable status on every platform in this list:

- Claude API
- Amazon Bedrock
- Amazon Bedrock (bedrock-runtime)
- Claude Platform on AWS
- Claude Models on Google Cloud (Anthropic managed)
- Claude Models on Google Cloud (Google managed)
- Microsoft Foundry

None of these is marked as beta, so your team can build the agent on Foundry, on either Google Cloud option, on the AWS options or on the Claude API itself.